A help-desk technician, Paolo, gets a ticket: Claude Code closes right at launch on a developer's Windows machine. The company enforces organization sign-in. The developer insists configuration exists, pointing to settings in their own per-user Windows registry.

This can be deliberate behavior. Claude Code 2.1.247 (August 26, 2026) changed organization sign-in enforcement to exit at start when the administrator's managed settings cannot be read. The exit happens even if host-supplied settings or per-user Windows registry settings exist, so neither kind stands in for what the administrator set.

Paolo's check is whether the administrator's managed settings are readable on that machine. If they are not, making them readable addresses the cause, and adding more per-user registry values will not stop the exit.